**Q: Okay, so I was going to show my plugin agent when to fire by pasting in little sample dialogues, a user line and then an assistant line. Any reason not to?**

The triggering guide in the agent-development skill of Anthropic's plugin-dev plugin says not to use that transcript shape, because it mixes a turn-marker shape into the agent file. Its bad example:

```
user: "Can you check if everything looks good?"
assistant: "I'll use the reviewer agent..."
```

A scenario body, the text after a scenario's bold name, should describe what happens and what the agent should do, in third-person prose with no quoted utterances. The guide's good version reads: "The user has just implemented a feature (often spanning several files) and asks whether everything looks good. Run a review of the recent diff and report findings."